# Self-test: operating self-hosted Managed Agents workers

Each scenario involves a Claude Managed Agents environment of type `self_hosted`, where tools execute in containers you run.

**1.** A freshly launched per-session container fails, and the worker's error mentions the environment key. A colleague proposes adding `ANTHROPIC_ENVIRONMENT_KEY` to the container. Should you agree?

*No. That key grants access to all sessions in the environment. Look at the CLI or SDK version in the image (`ant` 1.32.0, Python 1.5.0, TypeScript 0.125.0, Go 1.72.0 or later) and confirm that the per-session work secret was delivered.*

**2.** A script spawned by `ant beta:worker poll --on-work` reads `$ANTHROPIC_WORK_SECRET` and finds it empty. Is the CLI broken?

*It is working as designed, since the command does not set that variable for the script. Extract the value from the work-item JSON on stdin with `jq -r '.secret // empty'`, hand it only to that session's sandbox, and keep it out of logs.*

**3.** An engineer expects a session's memory store to appear in a self-hosted sandbox as a live mount. What is actually there?

*A working copy. The live FUSE filesystem is what Anthropic mounts in cloud environments. On self-hosted, the SDK's `EnvironmentWorker`, or its `handle_item()` / `handleItem()` / `HandleItem()` method, downloads the store and syncs it.*

**4.** A Java team wants its self-hosted sessions to use memory stores. Can the Java SDK or the `ant` CLI worker mount them?

*Neither can, and the same holds for the C#, PHP, Ruby and Rust SDKs. The worker has to come from the Python, TypeScript or Go SDK. Self-hosted memory stores are also unavailable on Claude Platform on AWS and Claude Models on Google Cloud (Anthropic managed).*